**Shell scripts that handle files on a self-hosted server**

A shell script that uploads, lists, reads, downloads or uses files on a self-hosted Claude Managed Agents server gets a `400` error unless it declares the beta for the preview Files API. How it does so depends on the tool. Scripts built on cURL add `self-hosted-files-2026-12-09` to the `anthropic-beta` header. Scripts built on the `ant` CLI use `--beta`, and their session commands need a second beta next to the first:

```text
--beta self-hosted-files-2026-12-09 --beta managed-agents-2026-04-01
```